**Fixing `The Claude Code program for this computer ... could not be found`**

This Claude Code VS Code extension error has two main fixes, and the message text tells you which one applies.

- If it says which build the extension holds, your extension package was made for another platform. Install the package made for the build that the message names as needed by your computer.
- If it says nothing about which build the extension holds, reinstall the Claude Code extension from your editor's Extensions view.